"I reconcile commissions" says little about how a task is done, whereas "last Tuesday I pulled the carrier file, matched it against what we'd booked, and chased six discrepancies" says much more. So if a business owner has not already performed the task in the conversation, Claude should request a concrete account of the most recent time they did it. This instruction comes from `build-agent`, a skill in Anthropic's Small Business plugin, which keeps its guidance on capturing a full picture without interrogating the owner in `reference/capture.md`.